# Security review notes: what limits a Claude Platform OAuth billing integration

These notes assess an app that holds `billing:attribution` connections. Claude Platform OAuth is a Beta Service and might not be suitable for production use.

**What can a stolen access token do?** It authenticates as the app's operator service account, within the app's default workspace (`connection_token_workspace_id` in the API). Requests to `/v1/messages` and `/v1/chat/completions` that carry it are billed to the connection's customer. Only a listed set of endpoints accepts the token, and the rest refuse it.

**How wide is a revocation?** Passing an access token or refresh token as `token` to `https://auth.claude.com/v1/oauth/revoke` ends the connection it belongs to and all of that connection's tokens, so it can't be used to retire just one credential. The exception is an access token from a connection approved with the deprecated `org:billing_attribution` scope. Only that token ends, and closing its connection takes `connection_id` or `user_profile_id`.

**What else revokes a billing connection's tokens?** Besides revoking one of them, four events do, and each takes the current access token with it:

1. The customer or the app unlinks.
2. A refresh token already replaced by a refresh shows up again more than 30 seconds later.
3. The workspace that the tokens run in is archived.
4. The app exchanges the code of a new authorization request, approved with different scopes for the same user profile, which replaces the earlier connection.

Our own stale workers can trigger the second event, so refresh tokens need a single owner.

**Can errors be sent to an arbitrary address?** `auth.claude.com` delivers them only to a `redirect_uri` that matches a registered URI, and it doesn't redirect the browser for any other. The registered list is easy to audit: 10 entries at most, none with a fragment.